**Q: To see what my skill file looked like in round 6, do I have to replay six patches?**

No. In the `/claude-api hillclimb` loop, which improves a Claude-powered app round by round against a fixed eval, each round has its own directory, `vN/`. Besides the diff in `vN/change.patch`, the round should snapshot the full artifact as it stands after the change. That artifact is whatever you're iterating on: a system prompt, a skill file or something else.

For a skill file the snapshot would be, for example, `vN/skill.md`, so round 6's version sits in `v6/skill.md`. You can open it and inspect that round on its own, with no patch replay.